Where the gradual rollout has reached an organization, Claude can store a work or school Microsoft 365 file outside Microsoft 365, either in a cloud environment or on the computer it runs on. Two controls that might look like they prevent this in the Microsoft 365 connector do not. Leaving Cowork in the cloud off, its default on Enterprise plans, still allows a copy in another cloud environment or on that computer. Copies also remain possible with "File downloads from connectors" turned off.